**Do I still send `x-amz-security-token` alongside a Bedrock bearer token?**

*I assumed more credentials can't hurt, so my cURL call to Claude on `bedrock-mantle` has the bearer token plus everything from my old signed version.*

Take the signing pieces out. A bearer token, which AWS names an Amazon Bedrock API key, is used instead of signing, so a direct HTTP request to Claude in Amazon Bedrock that authenticates with one leaves out the request-signing parts. Examples of what goes:

- the `x-amz-security-token` header
- cURL's `--aws-sigv4` option
- cURL's `-u` option

What remains for authentication is a single header holding the token, either `x-api-key` or `Authorization`:

```
Authorization: Bearer <token>
```